Requests to a retired model fail, and on the Claude API the Messages API answers them with a 404 `not_found_error`. A notice dated November 23, 2026 scheduled that outcome for two model strings on January 22, 2027:

```text
claude-opus-4-5-20251101
claude-opus-4-5
```

The first carries a date and the second doesn't, yet both identify Claude Opus 4.5. Switching from one to the other buys no time, so an application using either has to migrate to another model ahead of the retirement date.